**Q: Why would anyone check the type of an event they've already deduplicated? In Claude Managed Agents reconnect code it looks redundant to me.**

The check is what lets the loop end. A terminal event may already be in the `events.list()` history, which marks its ID as seen, and then arrive again on the live stream. If "seen" leads straight to `continue`, that event is skipped and the loop never exits. Let the seen-ID test guard only your `handle()` call:

```ts
for await (const event of stream) {
  if (!('id' in event)) continue
  if (!seenEventIds.has(event.id)) {
    seenEventIds.add(event.id)
    handle(event)
  }
  if (event.type === 'session.status_terminated') break
  if (event.type === 'session.status_idle' && event.stop_reason.type !== 'requires_action') break
}
```

In this TypeScript loop, `seenEventIds` is the `Set<string>` filled during the history pass.